**Q: My understanding is that the only way to add a Claude Code plugin is by typing a command in the session. Is there really no config file option?**

There is one. Claude Code offers two routes for adding plugins, which are extensions that bring custom slash commands, agents, hooks and MCP servers. The command route is `/plugin`, which installs plugins from marketplaces once you have started Claude Code in your project with `claude`. The file route is the project's `.claude/settings.json`, where plugins can be configured instead. Anthropic's plugins README in the anthropics/claude-code repository names both options and points to the official documentation at https://docs.claude.com/en/docs/claude-code/plugins for detailed installation and configuration.